# Troubleshooting Claude smart reports: missing options and locked links

These entries cover smart reports, the Claude Enterprise feature that analyzes a team's Claude usage and cost. They assume an Owner or Primary Owner has already turned the feature on.

**No team or department can be selected for a new report.**
The selector needs one of two things: at least one RBAC group (a group that uses role-based permissions), or SCIM provisioning whose user payload contains department or cost center fields. SCIM is how an identity provider (IdP) syncs users to Claude.

**The groups exist but don't match real teams.**
Push department and cost center from the IdP as SCIM attributes and filter on those. Most IdPs can map these user attributes in the SCIM app configuration. The values become filter options for new reports once they are flowing.

**"Allow attributed view for people you share with" isn't available.**
This optional toggle, part of both creating and sharing a report, depends on the organization-level "Allow attribution to individual users" toggle. That setting is off by default, and an Owner or Primary Owner can change it under Organization settings > Capabilities, in the Analytics section.

**A colleague can't open a report.**
A shared report opens only through its sharing link. The link admits the people the report was shared with, plus admins who can already view reports, so forwarding it to anyone else doesn't grant access. Click "Share" and add the colleague, who must be a user in your organization.

**An unwanted report needs to be deleted.**
Deletion starts with archiving. In Analytics > Smart reports, choose "Archive" from the report's three-dot menu, then toggle on "Show archived" at the top of the page. Open the three-dot menu again, select "Delete," and click "Delete report."